A custom tool that the request defines in `tools` is the only kind whose call can be async on the Claude Messages API. Async means that the first answer is a `tool_result` with `status: "running"` and the outcome follows later. The definition needs no special property, so an ordinary entry qualifies:

```json
{
  "name": "run_tests",
  "description": "Run the test suite of one package. A run takes minutes.",
  "input_schema": { "type": "object", "properties": { "package": { "type": "string" } }, "required": ["package"] }
}
```

If the request no longer defines the tool, its call can't be async.